# Troubleshooting Claude for Outlook: attachments, repeating meetings, and sign-offs

These entries apply to the Claude for Outlook add-in, available on Pro, Max, Team, and Enterprise plans.

**Claude didn't read the PDF on my email.**
PDF attachments are not currently read inline. Save the PDF, then upload it through the sidebar. Inline reading, where Claude reads a file on the open email without your opening it, works for `.docx` and `.xlsx` attachments. If those fail too, check the version of Chrome or Microsoft Edge for Outlook on the web, or of the Microsoft Edge WebView2 Runtime for Outlook on Windows: at version 137 or earlier, Claude may not be able to read attachments.

**I want help with an attached slide deck.**
Open the `.pptx` file in PowerPoint. Work across M365 apps, which lets Claude share context between Outlook and PowerPoint, loads the email thread there as context.

**My meeting still doesn't repeat.**
Check these points:

- You must be the organizer, with the meeting open for editing. A new invite, a saved meeting, and a whole series all qualify.
- Claude lists the pattern, dates, time, and time zone, then waits until you allow the change.
- Nothing is saved or sent before you click Save or Send in Outlook.
- All-day events are not supported.

**My name appears in the closing and again in my signature.**
Claude usually ends a draft with the sign-off from your style guide, the description of your writing kept in Settings. If you have no guide, or it doesn't mention sign-offs, the usual ending is a short closing plus your first name, even when Outlook puts a signature below. Tell Claude how you want drafts to end. When the guide states that you don't sign off, Claude adds nothing.